Two squads at a car-sharing company each have their own workspace, and the platform lead wants the pricing squad kept out of the support squad's. She looks for a per-workspace member list to edit and finds none.

Claude Platform on AWS does not offer adding or removing users from individual workspaces. AWS IAM policies on workspace ARNs control that access instead. She grants or denies access to a specific workspace with an IAM policy that uses its ARN, in this format:

```text
arn:aws:aws-external-anthropic:{region}:{account-id}:workspace/{workspace-id}
```

The last segment is the `wrkspc_`-prefixed workspace ID, such as `wrkspc_01AbCdEf23GhIj`.

The same approach holds one level up. Organization membership on Claude Platform on AWS is managed with AWS IAM instead of the Admin API. Parts of the Admin API are not currently available on this platform, so a script built around it should be checked endpoint by endpoint.